A 400 error at the start of a polling run can come from state left over from the previous run. In Anthropic's Safety Cases API, which is in beta and belongs to the Compliance API, the pagination value sent as `page` works only within a single list result, and the API rejects it when the filters or the order differ. A new run that sends a newer `updated_at[gte]` has changed a filter. Finish paging within the run, and then discard `next_page` instead of keeping it.